Swapping the model in a Claude-powered app's configuration accomplishes nothing for a subagent that never receives the new value, and the failure can be silent. The same risk applies to effort and to the prompt. Any eval hill-climbing round devoted to such a setting is wasted. For apps that spawn subagents, the safeguard is a pre-loop propagation check with two parts: each tuned parameter reaches every subagent, and subagent turns show up in the traces.